**Seeing Claude API requests in our traces**

*Hi! I'm pretty new to observability. My team wants our Ruby service's calls to Claude to appear alongside the rest of our traces. What makes the Anthropic gem report them?*

The trigger is an OpenTelemetry tracer provider registered by your application. When one is registered, the Anthropic Ruby SDK emits a span, which is a trace record of one operation, for each request that it sends. The condition matters: span emission is tied to your application having registered that provider, so check this first if you see nothing for your Claude API requests.

Getting the spans into your observability platform is a further setup step. Anthropic's guide "Set up OpenTelemetry with the Anthropic SDK" covers how to send them there.